**Do you have to be an admin to run smart reports in Claude Enterprise?**

No. Owners can let team leads who aren't admins run smart reports for their own groups. Two conditions come with that: an owner has to allow it, and the team lead's reports cover that lead's own groups. Anthropic's stated reason is that the people closest to the work should be the ones acting on the findings. A smart report analyzes a sample of a team's transcripts and shows workstreams, spend, deliverables, friction points, and recommendations. Raising a spend limit from a report is a separate matter that requires an admin with billing permission.